**A 4,096-token cap is too tight when compaction can run**

Imagine an agent on Claude Opus 5.6 that caps output at 4,096 tokens and has compaction (beta) available. The model's summaries run long, so one could end early or not appear at all. The fix is a higher cap: 16,000 or more in general, and 64,000 or more if effort is `xhigh` or `max`. The setting to change is `max_tokens`, written `maxTokens` in Java and PHP and `MaxTokens` in C# and Go.

```json
"max_tokens": 16000
```